An event seating tool requests JSON from Claude Sonnet 5.5 in its prompt, without structured outputs. To remove the surrounding prose, the developer slices from the first `{` to the last `}`. It mostly works, until a reply like this arrives:

```text
Draft: {"table": 4}
Table 4 is full, so:
{"table": 6}
```

Claude Sonnet 5.5 occasionally writes a draft ahead of its final JSON, and his slice captures both. He should instead try parsing at every `{` or `[` in the `text` blocks, skip past each value that parses, and keep the last one.

One adjustment applies when the answer is a series of values, such as one guest record on each line. Keeping a single value would drop the other guests, so he keeps the last run of values with nothing between them except spaces, commas or line breaks.